# Review: a draft admin runbook for Claude's built-in browser

A colleague drafted a runbook for a Claude Enterprise organization. The built-in browser is the browser inside the Claude desktop app, and cookie import lets users bring cookies and site data from another browser on their computer so that sites open already signed in. Each draft line is followed by the reviewer's correction.

> "Any member can switch the browser on, and Claude tells everyone."

The **Built-in browser** setting in **Organization settings > Capabilities** is changed by an Owner or Primary Owner. On Enterprise plans, users get no automatic notice when it is turned on, so add a step for an internal announcement.

> "Cookie import is off until we enable it."

The default is on for Team and Enterprise plans. The draft's wording is right for organizations that have enabled HIPAA, where import stays off until an owner turns it on.

> "Set cookie import first, then turn the browser on."

Reverse the order. **Import cookies from other browsers** sits under **Built-in browser** and appears only while **Built-in browser** is on.

> "Test immediately after changing the import setting."

A desktop app that is already running can take up to an hour to receive the change, so an immediate test may show the old behavior.

> "Verify the import change in the audit log export."

The audit log export has no event of its own for this setting. If the organization has the Compliance API turned on, changes are recorded there as `built_in_browser_data_import_enabled`, so point the verification step at that name.